Making the Compliance API's Security posture endpoint return 404 for a whole organization is a side effect of turning off the Security posture page in claude.ai, and the 404 lasts until the page is on again. Few members can flip that switch in either direction. Neither **Can manage** nor **Can view**, the custom role settings for the page, is enough. The member must be an **Owner** or a **Primary owner**, or hold a custom role with **Owner access**.